**Admin here. How do I switch off `/ship` and `/steward` for the whole organization? Which skill name do I use for `/ship`?**

Use `ship-local`, which is the skill behind Claude Code's `/ship` command. `/ship` opens and reviews a pull request and has Claude work on feedback and failing checks, while `/steward` does that work on an open pull request without the review. To turn off both, set two keys under `skillOverrides` in managed settings:

```json
{
  "skillOverrides": {
    "ship-local": "off",
    "steward": "off"
  }
}
```

The first key covers `/ship` and the second covers `/steward`, so include both to remove the pair for your organization.